**I assumed only big uploads could fill up Claude's context window. My agent sends short messages, so I'm safe, right?**

Not necessarily. Every turn of a growing conversation with Claude adds more tokens to the context window, the limited space that holds what you send. Short messages still accumulate, so an agent whose conversations keep getting longer moves toward the limit turn by turn.

Files are a second route to the same limit. An app that sends more and more documents to Claude also sees its requests grow, and a long PDF alone takes up many tokens. If either pattern describes your project, the Claude Academy course on giving Claude the right context is aimed at it and teaches how to keep an agent going through many turns without running out of room.